A data-pipeline debugging agent investigates failures over many turns, and its developer wants the model to carry its reasoning from one turn to the next. The agent runs on a self-hosted Claude Managed Agents server that calls a company proxy under `inference.provider: gateway` with `format: anthropic-messages`, the format for gateways that accept Claude API requests.

With this format, keeping a model's earlier thinking takes two steps, in order:

1. Check that the gateway forwards the whole `anthropic-beta` header and the `thinking.block_binding` request field.
2. Set `inference.thinking_binding` to `true` in the server's settings file.

```yaml
inference:
  thinking_binding: true
```

The check comes first because turns can fail if the setting is on and the gateway drops the header or the field. The developer confirms the forwarding with the proxy's owners, adds the line, and restarts the servers.